**How to Run a Long Job with the Epiq Discover Tools for Claude**

The Epiq Discover tools for Claude work against the Epiq Discover eDiscovery platform. These steps cover the order of operations for heavy work on documents.

1. **Resolve the project.** Before any other action, identify the project with `list_projects` and select it with `set_active_project`. The workflow is project first, action second.

2. **Refer to things by name.** The tools take names for six kinds of objects: a project, a saved search, a folder, a tag, a coding form and a production template. Resolution of those names happens server-side. When a name is ambiguous, the response is the list of candidates, and you pick the intended one from it.

3. **Start the job.** Heavy document jobs available through the tools include OCR (optical character recognition), imaging, exports, and near-duplicate detection together with threading.

4. **Keep the job handle.** An operation that runs for a long time responds with a job handle, which is the reference used to follow its progress.

5. **Poll for status.** Check on the job with `get_jobs`. For short jobs, the `waitUntilDone` option works well.

6. **Collect the output.** Once a job has finished, it carries a `downloadHandle` for what it produced.

Steps 1 and 2 reinforce each other, because a project is one of the objects that can be supplied by name. If the project name matches more than one project, the candidate list comes back, and the right one should be chosen before any OCR, imaging or export work begins.